**The profile map in `/employment-legal:customize`**

The `customize` skill of Anthropic's employment-legal plugin (anthropics/claude-for-legal) has Claude display a map of the user's practice profile after reading the config. Settings are grouped, each with a one-line summary of its current value. There are ten groups: company / who you are, jurisdictional footprint, risk posture, people, hiring review, termination review, handbook, investigation preferences, workflow, and integrations. Claude then asks what the user would like to adjust.